**Is there a way to stop Claude Code from asking me before every file edit?**

Yes. Switch the session to the `acceptEdits` permission mode. A permission mode decides which actions Claude can take without asking you first, and in `acceptEdits` Claude creates and edits files in your working directory with no prompt. This describes sessions running on your own computer; cloud sessions handle Accept edits differently.

To confirm the mode is on, look at the status bar, which reads `⏵⏵ accept edits on` while it's active. Some actions can still prompt in this mode, for example writes to protected paths or to locations outside your working directory and `additionalDirectories`.